Ingrid, a freelance front-end developer, is tired of approving the same build command and the same reference site in Claude Code. Opening up every shell command and every website is more than she wants.

A specifier, written in parentheses after the tool name, narrows a Claude Code permission rule to specific uses of the tool. `Bash(npm run build)` matches the exact command `npm run build`, and `WebFetch(domain:example.com)` matches fetch requests to example.com. She lists both as allow rules, which run without manual approval:

```json
{
  "permissions": {
    "allow": ["Bash(npm run build)", "WebFetch(domain:example.com)"]
  }
}
```

File tools take specifiers as well. `Read(./.env)` matches reading the `.env` file in the current directory, whereas the bare name `Read` would match all `Read` tool calls.